**Q: I'm new to copyright and a bit stuck. Someone's work looks a lot like ours, but I have nothing showing they ever saw ours. Is there any way to prove copying?**

There can be. The copyright mode of the infringement-triage skill, in the ip-legal plugin of Anthropic's claude-for-legal repository, lists two paths to proving copying. The first is access plus probative similarity: the defendant had access to the work, and the two works share features probative of copying. The second is striking similarity, which applies even without proof of access: the similarity is so striking that independent creation is unlikely. With no evidence of access, striking similarity is the path that your facts would have to fit. The skill flags such issues for attorney review and does not decide them.